Three requests land on an employment lawyer's desk at a media company in one morning: an offer with a non-compete clause, a planned dismissal, and a question about whether a freelancer should really count as staff. The employment-legal plugin in Anthropic's claude-for-legal repository has a command for each.

`/employment-legal:hiring-review` reviews offer letters and restrictive covenants, with a jurisdiction check on non-compete enforceability, pay transparency and required notices. For the dismissal, `/employment-legal:termination-review` flags severance, release, final pay timing and high-risk indicators before the decision is made. The freelancer question goes to `/employment-legal:worker-classification`, which classifies an engagement as employee, IC (independent contractor), temp or vendor and includes a misclassification gap analysis.

Each result is a draft for attorney review, not a legal conclusion; the lawyer verifies and decides.